**Worked Example: A Function Member Reviews New Results in Claude**

Dana is a Function member in the United States with a Claude Pro plan, one of the plans (along with Max and Ultra) that can use the Function Health connector. That connector gives Claude access to her lab results from Function, and she has already enabled it. Her latest test results have arrived.

She starts by tracking progress over time:

> How have my lab results changed since my last Function test?

Next she turns to one area that interests her:

> How's my heart health?

For this question Claude retrieves only the data it needs in order to answer. Her full health record isn't accessed unless it is relevant to what she asked.

Her third request concerns food:

> Show me my nutrition plan.

Nutrition plans from the connector are informed by the member's lab results. They sit alongside its other two main capabilities, which are an at-a-glance summary of results by category and help in understanding which health areas may need more attention.

After reading the answers, Dana wonders whether one of her results calls for treatment. That question belongs with her physician. Claude with the Function integration is designed to help her understand and take ownership of her healthcare journey, and it is not designed to provide medical advice, diagnoses, or treatment recommendations. She notes the result and brings it to her next appointment.